**Q: I went looking in claude.ai for whatever is blocking my host after a `credential_host_restricted` on a domain entry, and I see nothing there. Am I stuck?**

No, the next step is your Anthropic account team. On a domain entry request, the Claude Tag API (beta, Claude Enterprise organizations only) returns this code when you try to allow a host that your organization blocks with an entry the API can't change. There are three ways forward:

1. Leave the blocked host out of your request.
2. Change the block entry in claude.ai.
3. Ask your Anthropic account team if claude.ai doesn't list that block entry.

You have ruled out the second option, so ask the account team if you need the host, or drop it from the request if you don't.